Scattered chat messages are the only record of which speed-ups an astronomy-club newsletter writer has been through. The volunteer who maintains it wants one view of everything considered for its Claude API calls.

The options table of a measured latency search, where many changes are weighed on an eval, provides that view. It has one row per lever looked at, including levers that were never run, under this header:

```
Option | What it moves | Status | Result: seconds, quality, cost | Note
```

Status is kept, dropped, can't tell or not tried. Result holds the ratio to the same pass's baseline (the current setup) with its interval, then quality and cost per task. Note does two jobs: it states which route measured the lever, and, where the lever is a trade, it states what the trade gives up.